Claude plan usage limits stop counting two kinds of activity starting June 15, 2026: Claude Agent SDK usage and the `claude -p` command, which is Claude Code's non-interactive mode. The limits themselves stay the same size. They remain reserved for interactive use of Claude Code, Claude Cowork, and Claude. For Agent SDK work, eligible Pro, Max, Team, and Enterprise users can claim a separate monthly credit.